`Handler.Create()` is how you write a middleware in the Anthropic C# SDK, and a middleware is the way to log requests to the Claude API. The SDK provides no logging option. After writing the middleware, set it in `Handlers` at the point where you create the client, such as an `AnthropicClient`.